The Synapse.org integration, which gives Claude search and retrieval over biomedical data on the Synapse platform, is delivered as a remote connector. It depends on Claude's ability to use remote connectors, and setup reflects that: an individual user connects Synapse.org from the connectors directory, while an Organization Owner on a Team or Enterprise plan adds it under Organization settings > Connectors.